The `Anthropic\RequestOptions` object given to middleware in the Anthropic PHP SDK is a single shared instance per request, and middleware must not modify it. Middleware (your code around HTTP requests) sits inside the SDK's retry loop, so it executes once for each HTTP attempt: on the first try and again on every retry. Each of those attempts sees the same options object, and so does each middleware in the chain, which is why the object is to be treated as read-only.